"Start fresh" is a voluntary migration option for people who have a personal Claude account on the same email address as a Team or Enterprise organization. Selecting it transfers nothing to the organization. The personal account closes, and its data is deleted under Anthropic's data retention practices, with no way to undo the choice. On the following step a copy of the data can usually be downloaded, although that copy leaves out the original files the person uploaded.